"Which of these two roles opens the transcript files?" asks an orchestra's IT manager, who holds the Amazon S3 bucket for a Claude-based season-programming assistant. She assumes that whatever writes a file can also fetch it, and that a role called review must read transcripts.

Neither assumption holds in the Enterprise Frontier Safeguards (EFS) setup for a customer-held bucket. The transcripts role can put objects under `transcripts/`, list versions and permanently delete them, but its policy contains no `s3:GetObject` at all. The review role does have `s3:GetObject`, in a statement named `ReviewReadsCasesAndResponses`, and it reaches two prefixes:

```yaml
Action: s3:GetObject
Resource:
  - Fn::Sub: "${RetentionBucket.Arn}/review-cases/*"
  - Fn::Sub: "${RetentionBucket.Arn}/review-responses/*"
```

Since `transcripts/*` is absent from that list, the answer to her question is that neither role can read a transcript. The excerpt comes from the review-only copy of the CloudFormation template.